A mechanical engineer has inherited a housing model from a colleague who left. She wants to try different wall thicknesses but cannot be sure the thickness value in the model controls the walls at all.

The `design-space-explore` skill in the Claude for Manufacturing plugin handles this at Step 2. It tells Claude to load `reference/parametric-check.md` always, before generating any CAD variants. There is no condition on that load.

A model is parametric when changing its parameters actually drives the geometry. The skill calls a base model that isn't properly parametric the most likely real-world blocker. Claude reads the parameter set of the model open in Autodesk Fusion, and if the parameters she asked to vary do not drive the geometry, it stops and says so rather than generating garbage. The result of the check is also recorded in the variant manifest, the table that describes the batch.